A fitness studio booking app's engineer has the go-ahead to remove compromised pods from Kubernetes fast. For a Helm install of a Claude Enterprise MCP tunnel, these commands run once the Owner has archived the tunnel, never before, and they cut open calls:

```bash
kubectl delete deployment,replicaset -n mcp-tunnel -l app.kubernetes.io/instance=mcp-tunnel --cascade=orphan
kubectl delete pod -n mcp-tunnel --grace-period=1 \
  -l app.kubernetes.io/instance=mcp-tunnel,app.kubernetes.io/component=gateway
helm uninstall mcp-tunnel -n mcp-tunnel
kubectl -n mcp-tunnel get pods
```

The last line verifies the result. If it lists a tunnel pod, the engineer runs the commands again. Only two kinds can stay: the `mcp-tunnel-setup` pods of a failed setup Job, until the stored credentials are deleted, and, with Argo CD, finished pods of the `mcp-tunnel-cert-renew` CronJob. With Argo CD, automated sync is turned off first. Argo CD and `kubectl apply` installs leave out `helm uninstall`.